A platform engineer stores each pairing of a Claude Tag Bundle and a Slack channel in a table, and she built a lookup of her own because she assumed that removing a Bundle and attaching it again would produce a new key. The Bundle Target returned by the beta Attach Bundle endpoint of the Claude API already gives her a stable one. Its `id` starts with `btgt_`, no two Bundle Targets have the same `id`, and a given Bundle and target always produce the same `id`, including after a detach and a new attach. She can use it as the table's key. The value is opaque, so her code should compare it whole and not read meaning from its characters.